A build job at a board-game café's reservation startup zips the team's agent procedures after each merge, uploads them, and updates a list of IDs. The job breaks often, and the procedures already live beside the code on GitHub.

Claude Managed Agents (beta) can read them from there. Attaching skills (reusable instruction folders containing a `SKILL.md`) through the agent's `skills` array (`Skills` in C# and Go) is one route. The other is to mount the repository on the session as a `github_repository` resource. At session start, the platform scans the repository's root `.claude/skills` directory and makes each skill it finds available, with no upload and no array entry.

Discovery runs in cloud sandboxes, and on Amazon Bedrock agents get skills from folders instead. Nothing reviews these skills before they load, so the team must trust the repository it mounts.